Accessfy Accessibility Checker – WCAG 2.2 is a plugin listed in the Claude marketplace, and its listing gives accessfy.ai as its site. According to that listing, the plugin uses Accessfy to check web pages, HTML and Word/PDF documents for WCAG 2.2 accessibility problems. It shows the score broken down by POUR principle and by standard, fixes findings in the user's code, simulates a screen reader and produces reports.